An engineering lead at an events company already captures transcripts from ordinary Zoom meetings. Now the business wants the same for webinars and for sessions in an app built on Zoom's Video SDK, and she is estimating whether that means three separate code paths.

It does not, according to the SDK Quickstart in the partner-built Zoom plugin (anthropics/knowledge-work-plugins repository). In the `@zoom/rtms` SDK, which receives Zoom RTMS media, `client.join(payload)` transparently accepts both `meeting_uuid`, used for meetings and webinars, and `session_id`, used for Video SDK. Only the webhook event names differ between the products, and the rest of the protocol is identical. Her team lists the three start events and keeps one join call:

```javascript
const RTMS_EVENTS = ["meeting.rtms_started", "webinar.rtms_started", "session.rtms_started"];

rtms.onWebhookEvent(({ event, payload }) => {
  if (!RTMS_EVENTS.includes(event)) return;
  const client = new rtms.Client();
  client.join(payload);
});
```